**First week with Anthropic's Rust SDK here. How do I make a new access-control group for my organization and check which groups already exist?**

These are RBAC (role-based access control) groups, and the Anthropic Rust SDK manages them through `client.organization().rbac_groups()`. Creating and listing share one path, `/v1/organizations/rbac_groups`. To make a group, call `create(RbacGroupCreateParams)`, which sends `POST` and returns an `RbacGroup` when awaited. To see existing groups, call `list(RbacGroupListParams)`, which sends `GET` and returns `Page<RbacGroup>`.

```rust
// create_params: RbacGroupCreateParams
// returns RbacGroup
client.organization().rbac_groups().create(create_params).await

// list_params: RbacGroupListParams
// returns Page<RbacGroup>
client.organization().rbac_groups().list(list_params).await
```

The type names are written `Rbac`, with only the first letter capitalized.